A subscriber checking how much their payment method was actually charged for a Claude Pro, Max, or Ultra plan bought on the web should not rely on the invoice total alone. Any credit from the account that paid towards the invoice, shown as an applied balance, is subtracted from the total first. The figure left after that subtraction is the real charge, and the invoice labels it "Amount due."